**What does the validation slice actually do if I add one to my Claude app's eval?**

It takes over the job of choosing between rounds. In eval hill-climbing (repeated rounds of changing the app and re-scoring it) with a three-way split, the roles are:

- **Train:** its transcripts are read to propose changes.
- **Validation:** scored each round, and its score picks the winner.
- **Test:** held back until the end.

Since test plays no part in deciding which round won, the final number is untouched by round selection. This structure is optional and intended for large sets, around 150 or more cases. Most evals don't gain enough to justify the extra bookkeeping and can stay with train/test.